**New here. If hillclimb reports compute everything from the example rows, what is `variants[].metrics` even for?**

It holds numbers that exist only at the level of a whole variant. A variant is one of the versions being compared in the eval, with the baseline listed first. Most metrics are scored case by case, and the hillclimb renderer aggregates those from `examples[].results`. Some figures have no rows behind them, and a typical one is a `train_score` pulled from `summary.json`. In the hillclimb state schema (v2), `variants[].metrics` is the fallback that carries such a figure into `report.html`.

The fallback applies only to metrics that never appear in any example's `scores`. If the same metric does appear per row, the value in `variants[].metrics` is ignored.